**Pairing session: one router, several Claude models**

Two engineers were building a service that sends weather questions to different models through the Claude Messages API. Ines wanted every request to trigger their `get_weather` tool.

She began with the branch for Claude Haiku 5.5 and typed a forced call, meaning a `tool_choice` that obliges the model to use a tool:

```json
{
  "tool_choice": { "type": "tool", "name": "get_weather" }
}
```

Tomas agreed that this was right, since Claude Haiku 5.5 accepts forced calls and will call the named tool. He stopped her from making it the shared default. Eight models return a 400 error for the `tool` and `any` types: Claude Sonnet 5.5 and 5.6, Claude Opus 5.5 and 5.6, Claude Mythos 5.1 and 5.2, and Claude Fable 5.1 and 5.2. For those branches they left `tool_choice` at `auto` and added a prompt sentence saying to use `get_weather` for questions about current conditions.

Next came an older branch that ran Claude Sonnet 4.6 with manual extended thinking, `thinking: {"type": "enabled", "budget_tokens": 10000}`. Ines noted that this model wasn't among the eight. Tomas pointed out a separate rule: with manual extended thinking, no model can be forced to call a tool. That branch also got `auto` and the prompt sentence.

Their handler processed only one call per response, so on the `auto` branches they switched parallel tool use off. The flag belongs within the `tool_choice` object:

```json
{
  "tool_choice": { "type": "auto", "disable_parallel_tool_use": true }
}
```

With this value the model makes at most one tool call in each response, which can also mean no call at all.